A tidy-minded engineer maintaining a fork of Anthropic's teacher skills sees extra files in the output folder after each lesson is built. Since teachers never look at them, he considers adding a cleanup step to delete them.

The `k12-lesson-plan-creation` skill in anthropics/k12-teacher-skills says to keep them. On its Word path, the skill tells Claude to render straight into `$OUTPUT_DIR`, the output folder, and to leave everything that `render_all.sh` writes in place:

```bash
bash scripts/render_all.sh lesson.json "$OUTPUT_DIR"
```

The script writes the `.docx` files plus `.html` and `lesson.json` working files. The reason for keeping them is revision: when a teacher asks for changes in a later turn, the documents are re-rendered from those working files, even though the teacher only ever sees the Word documents.